A customer-managed encryption key (CMEK) may not attach unless two things are already true: the organization's Compliance API is on, and Anthropic has approved the organization for Access Transparency, the feature that records views of covered content by Anthropic personnel. Without both, Anthropic can refuse to attach the key. Turn on the Compliance API and check the approval before making the attempt.